A music-lesson planner in PHP logs a rate-limit header for each ordinary Claude call. One new call goes through the beta namespace, `$client->beta->messages`, and the developer wonders whether its headers are reachable too.

They are. In the Claude API PHP SDK, `$client->beta->messages->raw` works the same way as `$client->messages->raw`: it returns the HTTP response, takes one array of camelCase keys instead of named arguments, and offers `parse()` for the normal result. The betas go into that array under the `'betas'` key:

```php
$response = $client->beta->messages->raw->create([
    'model' => 'claude-opus-5-6',
    'maxTokens' => 1024,
    'messages' => [['role' => 'user', 'content' => 'Plan a first piano lesson.']],
    'betas' => $betas,
]);

echo $response->getHeaderLine('anthropic-ratelimit-requests-remaining'), "\n";
$message = $response->parse();
```

Here `$betas` holds the betas that the app uses. If the call fails, the headers are on the exception's `$e->response`.